The format question in the /alts-brief skill, part of Anthropic's Claude for Financial Advisors plugin, asks whether the advisor would like the alternative-investments brief converted to .docx or .pdf. Those files are created only if the advisor asks, because markdown is the first-pass deliverable and heavy formats are materially slower. Where a same-date data conflict is open, its blocking question comes first, ahead of the rest of the chat close, and the format question waits for the answer, since a draft is not converted to .docx or .pdf.